Five kinds of credential source can be reported as the selected one for the Claude Platform `ant` command-line tool: a profile, Google Cloud, federation, an OAuth sign-in, or the environment variable holding an API key. A developer who needs to know which was chosen, and also wants the active profile's name, the active token's workspace and the configuration directory paths, gets all of it from a single command, `ant auth status`.